# What a database restore undoes in self-hosted Claude Managed Agents

A self-hosted Claude Managed Agents server runs in your own deployment, on Docker Compose or Kubernetes. Access comes through your Anthropic account team. People whose Claude Console organization already has access sign in to the Console and switch to that organization.

Restoring the server's database from a backup reverses four kinds of action if they happened after the backup: pauses, forced stops, archives, and deletes. An agent that an administrator paused after the backup is no longer paused in the restored database. The remedy is a matter of order: sandboxes stay off until those actions have been repeated. The work takes an administrator's credential and a terminal prepared the same way as for pausing an agent.

The ordinary restore procedure includes a step named "Start the old server". To preserve pauses, halt just before that step and bring up the servers alone, with no sandboxes. One condition comes first: when the encryption key was rotated after the backup was taken, the server must be given both keys before it starts.

With only the servers up, the administrator rebuilds the lost state:

1. Pause the agents again.
2. Repeat every forced stop.
3. Redo other changes made after the backup, such as key revocations.
4. Archive each session that ended after the backup.
5. Delete once more each session that had been deleted.

Workers and sandboxes start in a later step, and the applications that call the server start after them.